An organization admin can let a member run Smart Reports (aggregate usage analyses) on a limited population, either chosen directory groups or chosen values of a single directory attribute. When an admin sets or revokes that delegated scope, or when Smart Reports itself revokes it because the member left the organization, the change lands in the Claude compliance activity feed at `GET /v1/compliance/activities`. To find out whose scope was affected, read `account_id`, a required string holding an ID like "user_01HX...". The activity type to look for is `claude_insights_resource_access_updated`.